Yoodli, an AI roleplay platform for practicing sales conversations that is built on Claude, has two results that span its customer organizations, according to Anthropic's case study on the company. Sales reps who practiced three or more roleplay scenarios per week closed 23% more deals. New sales hires ramped 40% faster. The deal figure applies only to reps who reached that weekly level of practice.